Supplied metrics and evidence are the starting material for a concise performance report in Google Docs, and a skill from Automations.app is described as building such reports. It is distributed in the Claude marketplace as part of the plugin Google Docs Skills - Automations.app, whose summary names client reports among its topics. The skill is called google-docs-client-report.